`taskId`, `id` and `task_id` are the three input keys that a Python Agent SDK todo tracker tries, in that order, to learn which task a `TaskUpdate` call refers to. `TaskUpdate` is the task-tracking tool that changes or deletes a todo, and it appears only in sessions that have those tools. The tracker takes the first key that holds a value and drops the call when none does.

```python
elif block.name == "TaskUpdate":
    task_id = (
        block.input.get("taskId")
        or block.input.get("id")
        or block.input.get("task_id")
    )
    if not task_id:
        return
```